Where does `.build()` go? That is the question a developer on a ski-resort lift-ticket system asks while assembling the request that starts an agent run. Out of habit, she has moved it to the very end of the chain, after the spending limit.

For Claude Managed Agents sessions in the Anthropic Rust SDK, `.build()` comes in the middle. The builder takes `.agent(...)` and `.environment_id(...)` first. Further settings such as `.async_tools(...)` and `.budget(...)` are chained onto the `SessionCreateParams` value that `.build()` returns.

```rust
let params = SessionCreateParams::builder()
    .agent(&agent_id)
    .environment_id(&environment_id)
    .build()
    .async_tools(BetaManagedAgentsSessionAsyncToolsParams::enabled())
    .budget(BetaManagedAgentsBudget::limit(cap));
let session = client.beta().sessions().create(params).await?;
```

Here `cap` is a `BetaMonetaryAmount` whose amount is in cents, so `"500"` means $5. Both settings still go on before the beta `create` call, and the budget in particular can't be added once the session exists.